**Q: Which field separates company plugins from someone's personal ones in the Plugins API?**

The `owner` field of the Plugin object does, and it follows the plugin marketplace that the Plugin lives in. When the organization owns that marketplace, `owner` is:

```json
{ "type": "organization" }
```

When the Plugin lives in one member's personal plugin marketplace, the type is `user` and a `user_id` is included:

```json
{ "type": "user", "user_id": "user_01WxYzAbCdEfGhJkMnPqRsTu" }
```

Don't confuse `owner` with `created_by`, which records the member or Admin API key that created the Plugin. The Plugins API is available to Claude Enterprise organizations only, and not to Claude Platform (Claude Console) organizations or those with HIPAA readiness enabled.